**My market-news assistant runs on Claude Sonnet 5 at `high` effort, yet it often answers without touching the web search tool. I'd prefer a wording fix. What should the prompt say?**

Tell Claude Sonnet 5 explicitly when to use its tools and how to use them properly. When web search tools go unused, the prompt should clearly describe both why the model should search and how it should go about it. Something like this suits your case:

```text
Users ask about prices and company news that change daily, so use web search for those questions. Search for the company name plus the topic, and base your answer on the results.
```

The technique isn't limited to search. Adjusting the prompt with when-and-how instructions applies to any scenario where you want more tool use from Claude Sonnet 5.